Three kinds of material are meant to stay out of the weekday brief under the example settings of Anthropic's daily-brief quickstart, an agent that reads Slack channels and GitHub pull requests on Claude Managed Agents. Messages from bots are skipped, pull requests from dependabot are skipped, and so is anything inside a thread where the brief's reader has already replied. The instruction is the single entry under the Exclusions heading of the quickstart's example preferences file.